Osman, a real estate agent, finds that his Claude usage credits dropped overnight while the app was closed. The cause may be the custom widget on his home screen, a Claude for Android beta feature on Pro, Max, and Ultra. Past the plan's limit, new widgets, changes, answers from Claude, scheduled task runs, and safety checks use usage credits if credits are on, even with the app closed. If he turned on auto-reload, it can buy more credits.

He can stop this in either of two ways. He can turn off usage credits, or open the widget's page in the Claude app and delete the widget. Deleting usually stops its scheduled task too. If it doesn't, he deletes the task under Scheduled.